`compact_20260112` is the entry type that turns on compaction at a token threshold in the Claude SDK tool runner (beta), where the API summarizes the conversation once it reaches a threshold. Put an entry of this type in the `edits` array of the runner's `context_management` request parameter. You must also create the runner with the `compact-2026-01-12` beta, because the runner doesn't add it. The `context_management` value looks like this:

```json
{"edits": [{"type": "compact_20260112"}]}
```